**One run in sequence: checkpoints in the `portfolio-rebalance-review` skill**

Anthropic's Claude for Financial Advisors plugin includes `portfolio-rebalance-review`, a skill that takes a client portfolio from data pull to rationale memo. Several of its rules attach to a particular moment in the run.

**Step 1, pulling performance and holdings.** Most missing sources do not halt the review, and Claude is told to proceed with the best pass available. One case is different: when a system is connected but can't return holdings, Claude is to ask the advisor and stop.

**Step 2b, the analytics pass.** Two conditions must both hold. The analytics platform has to be connected, and the advisor has to agree to the portfolio save that the analytics need. Claude is to put that question plainly, once per conversation, ahead of the first save. If agreement isn't given, the run goes on and the analytics are left out.

**Step 4, the draft rebalance plan.** No sell is to appear until pending cash flows have been checked. These are contributions, withdrawals and RMDs (required minimum distributions).

**Step 5, the rebalance rationale memo.** The skill counts this memo as a books-and-records item, and directs that anything the advisor shares with a client go through `/compliance`.

**Step 6, output.** Claude is never to appear in the file in the first person. Because client portfolio and account data is confidential, the file holds only what this review needs. The closing chat message names every save that actually happened.